Running Google Ads and Microsoft Advertising (Bing Ads) search campaigns from Claude is possible through a hosted MCP (Model Context Protocol) server that Adspirer provides, called its Search Ads server. The Claude plugin built around that server is named Adspirer Search Ads. Adspirer is the maker of the plugin as well as the host of the server that the plugin relies on.